A `srvtoolu_...` ID identifies a code execution call in the Claude API's programmatic tool calling, where Claude's code (code execution version `code_execution_20260120` or later) calls your tools. The same value turns up in two places. Each `tool_use` block triggered by the code carries it as `caller.tool_id`:

```json
"caller": { "type": "code_execution_20260120", "tool_id": "srvtoolu_xyz789" }
```

The closing `code_execution_tool_result` block carries it as `tool_use_id`, here `"tool_use_id": "srvtoolu_xyz789"`. Comparing the two values connects each tool call to the code run that made it.